A flight-comparison assistant opens several airline sites side by side. Its developer wrote a helper that pastes a sentence such as "you have three tabs open" into every tool result, and she wonders how Claude is supposed to refer to one of them.

The browser use tool (`browser_toolset_20260801`) has a structured mechanism for this. Claude addresses tabs by `tab_id`. Your application, which runs the browser, is the source of truth for which tabs exist, and it reports them in a `browser_state` content block inside the tool result.

Claude never receives that block directly. The API renders two parts of it into the text Claude reads: the `tabs` list, and any download entries in `state_changes`, the field that reports a call's side effects. She can retire the helper, send the structured block from her executor, and let the API write the wording.